**Q: Am I remembering correctly that the bio-research plugin's Optimization Function Selection skill has three frameworks, each with two axes?**

Yes. The skill, in Anthropic's knowledge-work-plugins repository, defines three main frameworks for evaluating a project's impact:

- **Basic Science** asks "How much did we learn?" × "How general/fundamental is the object of study?"
- **Technology Development** asks "How widely will it be used?" × "How critical is it for the application?"
- **Typical Invention/Application** asks "How much good?" × "For how many people?"

A scientist picks the framework that matches the type of project and assesses the project on that framework's two axes.